**`tools` and `toolChoice` in MCP `sampling/createMessage`**

The `tools` and `toolChoice` params were added to `sampling/createMessage` requests by SEP-1577, a Model Context Protocol (MCP) proposal created on 2025-09-30. `tools` carries tool definitions with JSON schemas. With the two params, an MCP server can run its own agentic loop on the client's tokens, still under the user's supervision. SEP-1577 is a historical record, and the current MCP specification is authoritative.

```typescript
interface CreateMessageRequest {
  method: "sampling/createMessage";
  params: {
    ...
    messages: SamplingMessage[];
    tools?: Tool[]
    toolChoice?: ToolChoice
  };
}
```